While preparing a workshop for junior developers, Amara wants to put a real Claude Code instruction file on a slide. She has found some in a public repository and wonders whether she can caption one as the exact, word-for-word text that its author works with.

She can't assume so. The `CLAUDE.md` files in the `claude-code/claude-md/` directory of the GitHub repository anthropics/claude-code-playground are real files that people on the team use, but they are scrubbed of anything project-internal before they are added. As a result, some may be lightly edited from the original.

An accurate caption would say that the file is a real one from the team, with project-internal details removed and possible light edits. Amara can also draw on the commentary that comes with each file, which explains what the project is.